# Go/no-go review: switching a support backend from Claude Opus 5.5 to Claude Fable 5.2

A team that calls the Messages API with `claude-opus-5-5` meets before cutting over to `claude-fable-5-2`. Four questions decide whether the switch goes ahead, and the first one has to be answered before the others.

**Is the organization on Legacy ZDR?** Claude Fable 5.2 requires 30-day data retention. An organization with a legacy zero data retention (Legacy ZDR) arrangement either enables 30-day retention for the workspace or confirms eligibility with its Anthropic account team. This step precedes all other migration work. Without it, every Claude API request to Claude Fable 5.2 returns a 400 `invalid_request_error`.

**Does peak traffic fit?** Headroom observed on Claude Opus 5.5 is not evidence. Claude Fable 5.2 has a separate rate limit, and its token limits are lower at each tier. The team looks up those limits while production traffic is still on the old model.

**Is `effort` written into every request?** The `effort` parameter controls how deeply the model thinks. Claude Opus 5.5 defaults to `medium` and Claude Fable 5.2 defaults to `high`, so a request with no `effort` value runs one level higher once the model ID changes. The team sets the value explicitly, repeats its effort sweep on its own evals, and records new cost and latency baselines.

**Which model advises?** With the advisor tool (beta), the model doing the work is the executor and a second model is its advisor. This backend pairs a Claude Opus 5.5 executor with a Claude Fable 5.1 advisor, one of several advisors that Claude Opus 5.5 accepts. A Claude Fable 5.2 executor returns a 400 error for that advisor. Only two values work for the advisor's `model`: `claude-fable-5-2` and `claude-mythos-5-2`. The executor and the advisor are changed in the same release.